# Troubleshooting: Update Session rejects the request

These entries cover `POST /v1/sessions/{session_id}`, the Update Session call of Managed Agents (beta) in the Claude API. The first three concern `budget`, the enforced spend ceiling of a session.

**Reason `budget_create_only`.** The request tried to give a budget to a session that was created without one, which Update Session does not allow. A related limit applies to sessions that once had a budget: after `budget: null` removes it, no later update can add it back.

**Reason `budget_not_raised`.** The request lowered `max_list_cost` to a value equal to or less than the list cost that the session has already consumed. Choose a ceiling above the consumed amount. Budget amounts are in cents, so `"500"` means $5.

**Reason `model_not_budgetable`.** At least one model that the session is able to run has no public list price. A budget can be set only when all of those models have one.

**The body contains `vault_ids`.** This parameter is an array of vault IDs in the form `vlt_*`, meant for attaching vaults to the session. It is reserved for future use, and for now every request that sets it is rejected. Remove the field and resend the rest.

**The `agent` update does not go through.** The `agent` parameter changes the agent configuration of an existing session, and it has three conditions to check:

1. It can change `tools` and `mcp_servers`, and nothing else is updatable mid-session.
2. The session must have been created from an agent or deployment reference.
3. The session must not be running when the request arrives.